**Q: `/sandbox` in Claude Code shows just one tab, Dependencies. No way to pick a mode. Broken?**

It isn't broken. A program that Bash sandboxing needs is missing, and in that case the `/sandbox` panel shows only the **Dependencies** tab. The tab lists each program and marks the missing ones. On Linux, for example, it can list ripgrep, bubblewrap, socat and the seccomp filter, with bubblewrap marked as not installed. Install whatever is marked missing, then restart Claude Code. On Debian or Ubuntu, this installs bubblewrap and socat:

```bash
sudo apt-get install bubblewrap socat
```

If the tab reports Ubuntu's AppArmor restriction, which can stop bubblewrap from starting, fix that restriction too.